**Troubleshooting: an Agent Skill request left no file on disk**

*Symptom.* A Python script calls the Claude Messages API with a pre-built Agent Skill, such as the PowerPoint Skill `pptx`, and no document appears on your machine.

*Check 1: is code execution enabled?* Agent Skills, the packaged expertise listed in `container.skills`, require the code execution tool. Confirm that the request contains an entry like the one below and that `model` names a model supporting this tool.

```python
tools=[{"type": "code_execution_20260521", "name": "code_execution"}]
```

*Check 2: did you download anything?* The Skill creates its document in the code execution container and saves it as a file there. The response gives you a reference containing a file ID. Getting a local copy is a separate step that uses the Files API.

*Check 3: are you reading the right block?* The code execution tool runs a Skill's code through its Bash sub-tool. For that reason, generated files show up as `bash_code_execution_output` items nested in a `bash_code_execution_tool_result` block. With current code execution tool versions, this loop reaches them:

```python
file_id = None
for block in response.content:
    if block.type == "bash_code_execution_tool_result":
        if block.content.type == "bash_code_execution_result":
            for output in block.content.content:
                file_id = output.file_id
```

Three similar names are involved. The outer block in `response.content` has type `bash_code_execution_tool_result`, its `content` has type `bash_code_execution_result`, and the items in `block.content.content` are the outputs that hold `file_id`. A comparison against the wrong name means the loop never reaches the ID. Once `file_id` has a value, pass it to the Files API to download the document.